Birdwatchers using a sightings log sometimes paste a link to a picture and sometimes hand over a file from their camera card. The developer had planned two separate pipelines for getting these in front of Claude.

One block type in the Claude API handles both. An image block has the shape `{ type: "image", source: {...} }`, and only the `source` differs. For a picture at a web address, it is `{ type: "url", url }`. For image bytes sent inside the request, such as a local file, it is `{ type: "base64", media_type, data }`. With the TypeScript SDK:

```typescript
import fs from "fs";

const imageData = fs.readFileSync("heron.png").toString("base64");

const response = await client.messages.create({
  model: "claude-opus-5-6",
  max_tokens: 16000,
  messages: [
    {
      role: "user",
      content: [
        {
          type: "image",
          source: { type: "base64", media_type: "image/png", data: imageData },
        },
        { type: "text", text: "What bird is this?" },
      ],
    },
  ],
});
```

A pasted link uses `source: { type: "url", url: link }` in that same position.